With `cache_control` on block 50 of a Claude Messages API request, the positions examined for a cache read are block 50, block 49 and so on down to block 31. That makes 20 positions, because the marked block is counted first. At each one the system compares the prefix hash with entries already in the cache. Finding none, it stops, or it picks up again from the next explicit breakpoint if the request contains one. Claude prompt caching calls this 20-block range the lookback window.